**Reading the transcript and usage from a Claude Code mod**

A Claude Code mod that wants to look at the conversation so far can get it as a list in which each item has `role`, `text`, and `toolUses`; the call is `messages()`. A mod that needs to know how much of the context window is in use, or what the plan limits are, calls `usage()`. Both methods live in `$.session`, part of the mods API (`$`) handed to hooks, which also supplies details such as the model and the working directory.

```javascript
const messages = await $.session.messages()
// each item: { role, text, toolUses }
```